**Two things `expires_at` does not tell you**

`expires_at` is the timestamp beside `id` in the `container` field of a Claude API response for programmatic tool calling. It is a short rolling value, which rules out two readings. It does not report the container's lifetime limit of 30 days from creation. It also does not mark the deadline for returning a tool result, because on a paused response it falls after the pending call times out, about 4 minutes after the code made the call.

```json
"container": { "id": "container_xyz789", "expires_at": "2026-01-20T14:30:00Z" }
```